Firms differ in which system holds their portfolio data: a custodian such as Schwab, or a portfolio platform such as Orion Connect, Addepar or Envestnet/Tamarac. To learn which of these is actually connected, Claude is instructed to search for a platform's tools under that platform's own name, with guessing at tool-name prefixes ruled out. The instruction appears in Step 1 of `portfolio-rebalance-review`, a skill in Anthropic's Claude for Financial Advisors plugin.